**Test plan: assertions for a browser executor's outgoing results**

An executor for the Claude API's browser use tool (`browser_toolset_20260801`) runs Claude's member calls and replies with `tool_result` blocks. A reply can hold a `browser_state` block, which lists open tabs in `tabs` and events in `state_changes`. Each assertion below mirrors a rule whose violation makes the API return `invalid_request_error`, so running them locally catches a bad request before it is sent.

**Placement of `browser_state`**
- A result holds no more than one such block.
- A result with `is_error: true` holds none.
- A result that doesn't answer a browser member call holds none.

**Contents of `tabs`**
- When the list is non-empty, exactly one entry has `active: true`.
- No `tab_id` repeats.
- Every field in the block stays within its limits.

**Contents of `state_changes`**
- The array is never empty. A result with nothing to report drops the field, or the whole block.
- Each `tab_opened` refers to a `tab_id` found in `tabs`.
- Each `download_id` has one entry at most.
- An entry has only the fields that its `type` declares. For example, `error` belongs to `download_failed` and not to `download_started`.

**Tab management members**
- A successful `new_tab`, `switch_tab`, `close_tab` or `list_tabs` result has `content` made of one `browser_state` block and nothing else, since the API renders these results from that block.
- A successful `new_tab` result has exactly one `tab_opened`, and it matches the active tab.

**Conversation history**
- Every member `tool_use` in earlier turns has a `tool_result` with its ID. The test suite should include a batch that fails partway, because the calls that the executor skipped need answers as well.